Planning sprints at IDC Research (IDC) shrank from three weeks to three days, Anthropic reported in an article dated October 28, 2026. It also put the time for writing a new test, one that checks that code works, at about 20 minutes rather than days. For the planning work, IDC's product teams handed over research and internal files and received the plan's first draft from Cowork.